**Runbook: a Claude Managed Agents session is waiting on a tool call (Python service)**

**Scope.** This runbook covers sessions opened by the service with the Python SDK:

```python
session = client.beta.sessions.create(
    agent={"type": "agent", "id": agent.id, "version": agent.version},
    environment_id=environment.id,
    async_tools={"type": "enabled"},
)
print(session.id, session.status)
print(f"Trace: https://platform.claude.com/workspaces/default/agents/sessions/{session.id}")
```

**Step 1: find the session.** The returned object exposes `session.id` and `session.status`, and the code above prints both.

**Step 2: open the trace.** The link is assembled from the session ID. As written, it assumes an API key in the Default workspace. If the service's key belongs to another workspace, replace `default` in the path with that workspace's ID.

**Step 3: check the permission policy.** Look at the agent's `agent_toolset_20260401` entry. Its `default_config` applies across the toolset and may read:

```python
"default_config": {"enabled": True, "permission_policy": {"type": "auto"}}
```

Under the `auto` policy, a tool call can stop and wait for approval. Such a pause is expected behavior, and the reply has to come from the code that streams the session's events.

**Step 4: confirm what the event loop answers.** The two replies are `allow` and `deny`.

- When no person is watching the run, the loop answers `deny`.
- A loop that answers `allow` to every paused call is wrong and must be fixed, even if it keeps runs moving.

**Step 5: close out.** Record the session ID and trace link in the ticket, along with whether the run was attended.